Three consequences are possible for misconduct in Anthropic's Claude for Financial Advisors project: a warning, a temporary ban, or permanent removal from participation. Project maintainers decide which applies, and a maintainer who fails to follow or enforce the rules may be subject to those same outcomes. Both points are stated under "Enforcement" in CODE_OF_CONDUCT.md, the Code of Conduct of the GitHub repository anthropics/claude-for-financial-advisors.